**Where does the user's question go when I send search results?**

*Beginner here. Separate message, or some field on the result?*

It shares a `content` array with the results. In Claude's Messages API, one user message can mix block types: the example lists two `search_result` blocks, each with its own `source`, `title`, `content` and citation setting, then a `text` block holding the question.

```python
message = {
    "role": "user",
    "content": [
        {"type": "search_result", "source": "kb://article-1", "title": "Authentication",
         "content": [{"type": "text", "text": "Send the key in the Authorization header."}],
         "citations": {"enabled": True}},
        {"type": "search_result", "source": "kb://article-2", "title": "Limits",
         "content": [{"type": "text", "text": "Standard tier: 1000 requests per hour."}],
         "citations": {"enabled": True}},
        {"type": "text",
         "text": "Based on these search results, how do I authenticate API requests and what are the rate limits?"},
    ],
}
```

All results in a request need the same citation setting. Managed Agents doesn't accept this layout, since it takes search results only in tool results.